**"Model IDs and versioning" and its three naming concepts**

Claude Platform explains model naming under the title "Model IDs and versioning". Three concepts are covered there, each with an account of how it works:

1. model IDs
2. aliases
3. pinned snapshots

The address is https://platform.claude.com/docs/en/about-claude/models/model-ids-and-versions. A concrete model ID is `claude-opus-5-5`, which identifies Claude Opus 5.5 on the Claude API, while Amazon Bedrock uses `anthropic.claude-opus-5-5` for the same model.